**Q: Our Claude API agent took an irreversible action it shouldn't have in 1 of 200 eval cases, and the dashboard shows 99.5%. Why does that feel misleading?**

The mean is answering a different question from the one you care about. It's the right aggregation for typical-case quality, but the easy cases dilute a rare, serious failure until it barely registers.

For rare high-stakes behaviours such as data deletion or irreversible actions, aggregate with fail-on-any (a single bad case fails the metric) or worst-case (the lowest-scoring case is the result). Under fail-on-any, your run fails, which reflects what matters here. Keep using the mean for the metrics that describe how the agent usually performs.